**I assumed Claude re-analyzes my writing style each time a Small Business plugin skill drafts something for me. Is that how it's set up?**

No. The Small Business plugin, from Anthropic's knowledge-work-plugins repository, has a shared file called `voice-profile.md` that instructs Claude to read it before writing anything on the owner's behalf. If a profile already exists in that file, Claude is told to use it instead of building a new one. The file gives two reasons. Rebuilding the profile on every run wastes the owner's time, and it makes the voice drift from one skill to another. According to the file, owners notice that drift immediately.